FDA-Clinical-Protocol-Template.md is an asset of the clinical-trial-protocol skill in Anthropic's anthropics/healthcare GitHub repository. It is a suggested format for Phase 2 and 3 clinical trials funded by the National Institutes of Health (NIH) and conducted under an FDA Investigational New Drug (IND) or Investigational Device Exemption (IDE) application. Its safety material covers serious adverse event reporting in 8.3.6, then continues with 8.3.7 Reporting Events to Participants, 8.3.8 Events of Special Interest, 8.3.9 Reporting of Pregnancy, and 8.4 Unanticipated Problems.